**Anatomy of a `user.tool_confirmation` event**

`user.tool_confirmation` carries a client's decision on a paused tool call in Claude Managed Agents. `tool_use_id` holds the event ID of the paused call, which starts with `sevt_` and is not a `toolu_` ID. `result` is `"allow"` or `"deny"`. `deny_message` is optional and accompanies a deny. The targeted event must show `"ask"` in `evaluated_permission`, the field that records the outcome of the permission check; confirming any other event gets a 400.

```json
{ "type": "user.tool_confirmation", "tool_use_id": "sevt_def456", "result": "deny", "deny_message": "Read .env.example instead" }
```